With `write:plugins`, an Enterprise Admin API key in a Claude Enterprise organization can use each `POST` and `DELETE` endpoint of the Plugins API. The operations covered are:

- creating a plugin or a new version
- changing the version that members are served
- deleting a plugin
- setting and removing installation settings, which control who can use an organization-owned plugin
- setting a marketplace's default
- validating a marketplace

Reads are excluded. A key holding only this scope cannot call the API's `GET` endpoints.